**A cheaper configuration may also be asking for less guidance**

When tuning an agent that pairs an executor model with an advisor model, a drop in the number of consults can come from a setting outside the tool definition. In the Claude Messages API, where the advisor tool is in beta as `advisor_20260301`, reducing effort can lead the executor to seek advice less frequently. Before settling on a level, compare effort settings using the models and tasks you actually run, including baselines that have no advisor.